Ingrid edits a trade newsletter for beekeepers. She has past issues to hand to her agent, she needs to collect the drafts it produces, and she would like it to get smarter over time.

The launch-your-agent skill answers the first two needs with the Files API at `/v1/files`. It supports upload, listing with `?scope_id=`, and download. The skill uses it for eval cases, for inputs already on hand, and for retrieving a Claude Managed Agent's outputs, with the output-fetch lines written into `LAUNCH.md`.

Learning is set up separately through memory stores. A store is created with this call:

```
POST /v1/memory_stores
```

It is then attached through the session's `resources[]`. The skill records this in the memory section of the build sheet and puts the seed calls in `LAUNCH.md`.